A hotel concierge chatbot gains a spa-booking ability only after the guest confirms a room number. Its developer rebuilds the `tools` array at that point, and the reasoning from earlier turns stops being valid.

The cause is preserved thinking on the Claude API: when a `thinking` block is replayed, the API checks that the conversation before it is unchanged, and a rewritten tool list is a change. The beta `inline-tools-2026-09-15` offers tool changes by value for this case. The `tools` array stays exactly as the first request sent it, on every request. Each later change is one appended `role: "system"` message, here a `tool_addition` block holding the spa tool's full definition. Nothing already sent moves, so earlier thinking blocks keep verifying. The appended message must itself stay as sent, since rewording or deleting it later counts as an edit.